**`getMigrationChannelsMapping` and `getMigrationUsersMapping`**

These are the two GET operations in the Chat Migration tag of the Zoom Team Chat API. `getMigrationChannelsMapping` returns migrated Zoom channel IDs, and `getMigrationUsersMapping` returns migrated Zoom user IDs. Both live under `/chat/migration/mappings/`, relative to the base URL `https://api.zoom.us/v2`, according to the `team-chat.md` endpoint inventory of the Zoom plugin in anthropics/knowledge-work-plugins.

```
GET /chat/migration/mappings/channels
GET /chat/migration/mappings/users
```